Only when sessions trust each other should a self-hosted Claude Managed Agents setup place the environment key inside session containers. Anthropic's claude-quickstarts repository attaches that warning to a webhook-started demo which, like `docker/`, passes the key in. There, a Cloudflare Worker launches one Cloudflare Container for each session, with `ant beta:worker run` as the process inside it. The demo's directory is `cloudflare-containers/`.